`EnableFollowHostVideoOrder()` is a method of `IMeetingVideoController`, the video controller in the Zoom Meeting SDK, and it makes participants follow the host's video order. The Zoom plugin's example surrounds it with two companion calls. `IsSupportFollowHostVideoOrder()` runs first to confirm that the feature is supported, and `IsFollowHostVideoOrderOn()` runs afterward to report whether following is currently on.

```cpp
if (videoCtrl->IsSupportFollowHostVideoOrder()) {
    videoCtrl->EnableFollowHostVideoOrder(true);
    bool isFollowing = videoCtrl->IsFollowHostVideoOrderOn();
}
```